**Why a latency search on a Claude workload starts with rules and noise**

A measured latency search compares many possible changes to a Claude workload, such as caching, model choice, effort and thinking, on an eval that covers the workload. Its first safeguard concerns the order of writing and reading. The plan and the decision rules go into the report file before any comparison runs, and the results of each stage are recorded before the next stage's results are looked at. Working in this order means no rule can be picked after its outcome is known. Rules may still change later, provided the reason is written next to the changed rule.

Rules need numbers, and those come from the baseline run. This run includes no candidate change. The current setup runs twice, side by side, over one set of tasks. Because both runs use the same setup, the gap between them is noise, and it is read both in seconds and in quality. With those two figures known, each rule can be written with its values filled in.

The same run has two more uses. It supplies measurements for pricing the plan, and it feeds the check of the eval itself, a check that precedes every search.

Five rules are then fixed:

1. Which wait is being shortened, and at which percentile.
2. What clears the quality bar, with its number.
3. The cost limit per task.
4. What counts as a difference in seconds.
5. How a tie is settled.